The preamble of the GNU General Public License (GPL) version 3 says developers who use the license protect users' rights with two steps: they assert copyright on the software, and they offer the license, which gives legal permission to copy, distribute and/or modify it. The preamble adds that the GPL explains there is no warranty for the software. It also says modified versions must be marked as changed, so their problems are not attributed erroneously to authors of previous versions.